QuickBooks in Claude, Anthropic's plugin built with Intuit, came with an onboarding figure at its launch. Anthropic reported on December 8, 2026 that 62% of customers who were new to QuickBooks and started in Claude connected a bank account within their first week. The figure applies only to that group of new customers.